The `/validate-data` skill, part of the Data Analyst plugin in Anthropic's knowledge-work-plugins GitHub repository, reviews an analysis before it is shared. Under the heading "Other Statistical Traps" it lists seven problems to check for: Simpson's paradox; correlation presented as causation without supporting evidence; small sample sizes leading to unreliable conclusions; outliers disproportionately affecting averages; multiple testing or cherry-picking significant results; look-ahead bias; and cherry-picked time ranges that favor a particular narrative.